**What is the Print.com thing on the Claude marketplace, and who makes it?**

It is the Print.com connector for Claude, published by Print.com BV and listed on the Claude marketplace. The connector brings Print.com's online-print platform into Claude, so you work with it through natural conversation. From inside Claude you can browse the product catalogue, configure print products and price them, get shipping estimates, and manage your Print.com orders. Print.com BV describes the connector as a way to do all of this "without leaving Claude."